**Why the observatory's bot hasn't reported yet**

An observatory's chat bot relays the agent's wrap-up after it sorts a night's images. Tonight the background job is over, the agent's main conversation is still waiting for the telescope server to answer a call, and no wrap-up has come.

In Claude Managed Agents (beta), the job is a workflow run, the execution of a program that the agent wrote to run many agents. `workflow_run.status_ended` carries the run's `result`, and the agent then gets a turn to read how the run ended. The timing of that turn varies:

| Situation | The turn |
| --- | --- |
| At the session's budget | Comes later |
| Primary thread waits on your client | Comes later |
| After an interrupt | Might not come |
| After an archive or termination | Doesn't come |

Tonight's turn is only delayed. With async tools, the agent can read how a run ended while a call waits on your client. The bot can also post `result` itself.